# Self-check: applying to Anthropic at a vendor's request

A company that uses Claude inside a vendor's product applies through the vendor's link to the Verification Portal, Anthropic's site for program applications. Approval can yield a data retention exemption under the vendor's legacy zero data retention (Legacy ZDR), or Enterprise Frontier Safeguards (EFS, in beta) when the vendor supports it.

**1. You've signed in through the link. What comes before starting the application?**
Clicking **Link profile**, which connects the organization to your user profile at the vendor. After that, open **Enterprise Frontier Safeguards** and apply, choosing **From a platform's link** if the form asks how you're applying.

**2. The page shows In review. How will you learn the result, and what can you do now?**
Anthropic emails the decision. The application's page states when to expect it and flags anything to answer or retry. A company that intends to use EFS starts on the program requirements, since meeting them can take time.

**3. Which path involves accepting terms?**
Only EFS, where the company confirms the program requirements and accepts the terms in the portal. The exemption has no terms to accept.

**4. The result is You're approved, with Set up organizations. Is everything closed?**
No. The EFS terms aren't open to the company, but it can still get the exemption through the vendor where Legacy ZDR applies. For EFS, click **Contact support**.

**5. Name three EFS setup choices that you can't undo yourself.**
Accepting the terms, selecting **Customer use**, and linking another of the company's organizations.